**Q: Is there ready-made wording that gets Claude Opus 5.5 to check its own work between computer use steps?**

There is. With the computer use tool (`computer_toolset_20260801` on the Claude API), Claude Opus 5.5 sometimes proceeds as though an action succeeded without explicitly checking the result. Adding this text to your prompt is the suggested prevention:

```text
After each step, take a screenshot and carefully evaluate if you have achieved the right outcome. State in one sentence what the screenshot shows and whether the step succeeded. If it didn't, try again. Only when you confirm a step was executed correctly should you move on to the next one.
```

It asks for a look at the screen, a one-sentence verdict and a retry after a failure.